**How do I make a Claude API federation rule that only accepts tokens from pushes to main in one particular repo? And do the numeric IDs go in as numbers?**

Use `match.claims` in the body of `POST /v1/organizations/federation_rules`. The `match` object holds the conditions that a verified JWT must satisfy for the rule to apply. Anthropic's example for this endpoint pins four claims, and every value is a string, including the numeric-looking IDs:

```json
"match": {
  "claims": {
    "event_name": "push",
    "ref": "refs/heads/main",
    "repository_id": "123456789",
    "repository_owner_id": "987654321"
  }
}
```

Swap in your own repository and owner IDs, keeping the quotes. Rules on well-known shared issuers (GitHub Actions, GitLab, Buildkite, Terraform Cloud, Google) must constrain tenant identity through an identity-bearing claim, a tenant-pinning subject prefix, or a CEL condition that references one of those identity claims.